For cloud resource management, deployments and Azure services on Microsoft's cloud platform, the Claude plugin marketplace carries a plugin that supplies a Microsoft Azure MCP integration. Someone looking through the marketplace for an Azure connection that covers those three areas will find it under the name Azure Skills. The address of its listing is claude.com/marketplace/plugins/azure-skills, where the final segment, `azure-skills`, is the plugin's name in lowercase with a hyphen.